Gardeners using a frost-warning app keep asking how fresh the forecast page was that Claude read. The app's developer has been stamping each answer with her own server clock, which only records when the reply reached her.

The beta Claude Messages API reports the retrieval time itself when Claude uses the web fetch tool. A successful `web_fetch_tool_result` content block contains a `web_fetch_result` block with three data fields. `url` is a string, `retrieved_at` is an ISO 8601 timestamp of when the content was retrieved, and `content` is a block of type `document`. Because `retrieved_at` can be null, her display needs a fallback text. This JavaScript takes `block` as the parsed `web_fetch_tool_result`:

```javascript
const result = block.content;
if (result.type === "web_fetch_result") {
  const when = result.retrieved_at ?? "time unknown";
  console.log(`${result.url} (retrieved ${when})`);
}
```